Where can a history be divided so that the thinking blocks in the retained messages stay usable? One accepted answer is the gap after Claude has replied and before the user speaks again: the summarized part ends with an `assistant` message and the kept part begins with a `user` message. That gap meets the cut-position condition for kept thinking in keep-tail compaction (beta header `compact-2026-09-04`, Messages API). It matters when thinking blocks are sent back on a model with preserved thinking, and it covers only the placement requirement, not every condition for kept thinking.